Fiona Fung, Director of Engineering for Claude Code, gave a session at Code with Claude about running an AI-native engineering organization. In it she walked through what broke at Anthropic, naming three areas: review, ownership and hiring. She also covered the norms that Anthropic had to rewrite in order to keep shipping. The session was recorded, and its page on claude.com offers the recording to watch.